The escalation-flagger skill in Anthropic's commercial-legal plugin (repository anthropics/claude-for-legal) has Claude settle which side of the contract the company is on before it matches an issue to the escalation matrix. The company is purchasing-side when the counterparty is a vendor or supplier providing goods or services. It is sales-side when the counterparty is a customer buying the company's product or service. The skill notes that this is usually obvious, and tells Claude to ask when it isn't.